**Q: Claude in Chrome keeps asking for my approval on a store I use all the time. My coworker says it always asks and nothing can be done. True?**

That isn't right. Whether Claude in Chrome asks for permission before visiting new sites depends on your permission mode, so the behavior isn't the same for everyone. For websites you trust, you can also grant site-level permissions, which let Claude work on those specific domains without repeated approvals. A site-level grant covers only the domains you gave it to. For new sites beyond those, your permission mode determines whether Claude asks before visiting.